Claude Duet, Anthropic's proactive agent app, has been used by the company's own staff, and Anthropic described some of their habits. Boris Cherny, who leads the Claude Code team, talks through his mental to-do list with it on walks instead of saving the work for his desk. Chelsea Larsson, who leads the model and product behavior design team, hands it her to-do list before leaving to be with her kids, and it saves the results for an evening report.